**Say I stack middleware A and B in the Anthropic SDK and a retry happens. Does my code get an intermediate response, and who sees the response first?**

Your code gets nothing until the last attempt is finished. Middleware is code that sits between the SDK and its HTTP client, and every attempt makes the same round trip. Outbound, the SDK hands the request to A, A forwards it to B, and B forwards it to the HTTP client. Inbound, the order is reversed: B sees the response first, then A, and then the SDK. When the SDK retries automatically, that whole loop runs again through both A and B. After the final attempt, the SDK returns the result to the code that made the API call.